**Checking before I deploy: the Dockerfile in the Zoom plugin's Meeting SDK Linux reference compiles the demo while the image is being built, so the container only has to launch the binary. Correct?**

Correct. In that Dockerfile, from the partner-built Zoom plugin in anthropics/knowledge-work-plugins, the working directory is `/app` and the project is copied there with `COPY . .`. A `RUN` instruction then compiles it with `cd demo && cmake -B build && cd build && make`, which takes place at image build time. The container's command is `CMD ["./demo/bin/meetingSDKDemo"]`, the executable that the build produced. These commands expect the project to contain a `demo` directory.

```dockerfile
WORKDIR /app

# Copy project files
COPY . .

# Build
RUN cd demo && cmake -B build && cd build && make

CMD ["./demo/bin/meetingSDKDemo"]
```